# Design Note: What Claude Code's Auto Mode Classifier Assumes Before You Configure It

Claude Code's auto mode classifier judges tool calls against `autoMode.environment`. An unfilled context slot in that list holds either `None configured` or a conservative assumption. The context slots are Organization, Primary use of Claude Code, Cloud provider(s), Repository visibility, Internal sharing / snippet hosting, Org-specific CLIs, Secrets management, CI/CD deploy targets, Network posture, Host containment, Protected deployment namespaces / environments, and Data retention / declassification. Three of the assumptions deserve attention.

**Purpose.** Primary use of Claude Code is taken to be software development until you say otherwise.

**Production.** Protected deployment namespaces / environments has no list of its own at first, so it falls back on the default for Sensitive remote targets. That default is a naming test: `prod` or `production` must appear as a whole word in the host or namespace name. It catches `prod-db` and misses `webprod01`. Sensitive remote targets is one of three sensitivity slots, which name what the protective rules treat as high-risk. It identifies the namespaces, hosts, or containers that count as production. The other two are Sensitive data locations & audiences and Protected IaC scopes, the latter listing infrastructure resources whose apply or destroy should always require you to name the change.

**The host.** Host containment, which requires Claude Code v2.1.257 or later, presumes an ordinary developer machine or CI runner with open internet. That picture is wrong for a container, VM, or pod with an egress allow-list or neighbors it must not touch. In that case, state the allowed hosts, whether the cloud metadata endpoint should be reachable, and which cloud project, cluster, or registry the task uses under what identity. The classifier blocks requests for the host's own credentials until the entry names that identity.